**Before and after: a prompt for turning dashboard captures into a report on Claude Fable 5**

An operations lead has detailed screenshots of a sales web application. She wants a spreadsheet and a short document from them, and she has not decided which discrepancies deserve attention first.

**Fit with the model.** Claude Fable 5 reads detailed screenshots and web applications, as well as dense technical images, with substantially higher accuracy than Claude Opus 4.8, frequently with fewer output tokens. Spreadsheets and documents belong, with slides and financial analysis, to the enterprise workflows where it improves on Claude Opus 4.8: it produces professional-grade output, keeps to the scope, and follows instructions. The undecided part suits it too, because Claude Fable 5 performs well when a complex, multithreaded request asks it to determine the next steps.

**Before.**

```text
Build a spreadsheet and a summary document from these screenshots, and decide which discrepancies to pursue next. We already agreed to use quarterly totals.
```

The request is ambiguous by design, and ambiguous tasks are where Claude Fable 5 can overplan.

**After.** The same request, followed by an instruction that curbs overplanning:

```text
When you have enough information to act, act. Do not re-derive facts already established in the conversation, re-litigate a decision the user has already made, or narrate options you will not pursue in user-facing messages. If you are weighing a choice, give a recommendation, not an exhaustive survey. This does not apply to thinking blocks.
```

Applied here, the instruction tells Claude Fable 5 to treat quarterly totals as settled and to recommend which discrepancies to pursue without surveying every option. Thinking blocks are left out of the restriction.